The earlier-model rules for structured outputs apply to Claude Mythos Preview and to every model whose version number is 5.5 or lower, Claude Haiku 5.5 and Claude Fable 5.2 being two examples. These models remain subject to the feature's general JSON Schema limitations. Their schema rules depart from those limitations in three areas: nonstandard keywords such as `nullable`, the capitalization of `enum` and `const` values, and references to the root schema (`"$ref": "#"`).